**`client.organization().rate_limits()`**

The `client.organization().rate_limits()` resource of the Anthropic Rust SDK exposes a single method, `list(RateLimitListParams)`. It calls `GET /v1/organizations/rate_limits`, and awaiting it returns `Page<OrganizationRateLimit>`. This resource has no `update` method. Rate limits for an individual workspace belong to a separate resource, `client.organization().workspaces().rate_limits()`, which offers `list` as well as `update`.

```rust
// params: RateLimitListParams -> Page<OrganizationRateLimit>
client.organization().rate_limits().list(params).await;
```